Everything a small architecture practice has built on Claude Platform on AWS, including its internal building-code lookup tool, still runs in the Default Workspace. The developer hopes to turn on the extra safeguards right there and avoid moving anything.

That plan doesn't work with Enterprise Frontier Safeguards (EFS), a beta feature. The Default Workspace can't use EFS at all. Reusing one of the practice's other existing workspaces isn't the path either: on Claude Platform on AWS, EFS goes in a newly created workspace even when an organization already has several. The developer creates one on the Workspaces page (https://platform.claude.com/settings/workspaces). Whether the **Enterprise Frontier Safeguards** card is selected at creation depends on the organization: yes with a Legacy Zero Data Retention (ZDR) arrangement, no without one.